A veterinary clinic has run its appointments on the same program for many years, installed on a computer in the back office. The practice manager, Helen, asks Claude to connect to it, and every search comes back empty.

The discovery guide of the build-connector skill, in Anthropic's small-business plugin, plans for this outcome. Its fifth and last case is headed "Genuinely nothing," and Claude reaches it only after checking native connectors, Zapier, a documented API and a scheduled export. The guide describes the case as rarer than it looks, but real: some older on-premise systems (installed locally) and vertical systems (built for one industry) have no external surface at all.

When that happens, the skill tells Claude to say so honestly and to give the owner the options that remain. Helen would get a plain no, followed by whatever workarounds her program still allows.